**Which Canva API errors does the canva-creator skill plan for?**

Five of them. The canva-creator skill belongs to Anthropic's small-business plugin in the anthropics/knowledge-work-plugins repository, and its Canva Connect API reference lists these error codes to handle:

- `PERMISSION_DENIED` means a scope is missing or the account is on the wrong Canva tier.
- `DESIGN_NOT_FOUND` means the design ID is wrong.
- `AUTOFILL_FIELD_NOT_FOUND` means a field name doesn't match the template.
- `RATE_LIMIT_EXCEEDED` means too many requests were sent.
- `JOB_FAILED` means an asynchronous job failed.

The reference pairs each code with a recovery step, such as re-listing designs to confirm an ID after `DESIGN_NOT_FOUND`, or checking `job.error.message` after `JOB_FAILED`.